**`UnexpectedStatusCodeException` after Anthropic Java SDK 3.5.0**

`UnexpectedStatusCodeException` covered fewer cases after version 3.5.0 of the Anthropic Java SDK, released on 2026-11-04. That version added exception classes for HTTP statuses and for API error codes. Six statuses, 408, 409, 412, 413, 431 and 499, began throwing their own classes, so responses with those statuses were no longer reported as `UnexpectedStatusCodeException`.